An operations manager at an advisory firm asks two practical questions before her colleagues link their custodian's data to an AI assistant. Could the assistant change anything in an account? And would a junior associate suddenly see more than he sees today?

For the Schwab Advisor Services connector for Claude, the listing answers both. Access is read-only, so the connector retrieves information and does not alter it. What it retrieves is information available through Schwab Advisor Center, including position details, transaction information, alerts and more. It also respects the user data access permissions established by the advisor's firm. The associate's access through Claude therefore follows the permissions the firm has set for him. He could ask about positions, transactions or alerts within those permissions.